In-house lawyers who govern a company's use of AI have to triage new use cases, assess their impact, review vendors' AI terms, and compare regulations with internal policy to find gaps. Anthropic's claude-for-legal GitHub repository covers those four workflows with one plugin. At its center sits a practice profile for the team, learned from the team's own AI policy, its key vendor AI agreements and a reference impact assessment. This plugin is the AI Governance Plugin, `ai-governance-legal`.